**`CLAUDE_CODE_SUBPROCESS_ENV_SCRUB` and hooks**

`CLAUDE_CODE_SUBPROCESS_ENV_SCRUB`, when set to `1`, makes Claude Code remove the variables covered by its environment scrub from the environment of most hooks. Hooks are user-defined handlers that run automatically at lifecycle events, and a hook process inherits the parent environment minus what Claude Code removes. The scrub applies to most hooks, not to every one. In a session that gets the HIPAA configuration, Claude Code also removes Anthropic credentials from the hook's environment.

```
CLAUDE_CODE_SUBPROCESS_ENV_SCRUB=1
```